**Q: I've just started poking around the Zoom plugin for Claude. Is there one place in it that lists every endpoint for Zoom's Scribe service, or do I have to piece that together myself?**

One file covers it. The Zoom plugin, a partner-built Claude plugin in Anthropic's knowledge-work-plugins GitHub repository, includes a reference titled "Zoom AI Services API" at `skills/rest-api/references/ai-services.md`. The file describes itself as the authoritative endpoint inventory for AI Services / Scribe and says that it mirrors the official Zoom API Hub OpenAPI document for that product area. Each endpoint appears in a table with its HTTP method, path, short summary and operation ID. The reference also links to the OpenAPI JSON it mirrors and states the API base URL, `https://api.zoom.us/v2`.